An escape-room company lets game masters choose how long an uploaded hint sheet stays usable by Claude. The Java admin form has a dropdown running from "15 minutes" to "one year", and both ends need trimming.

An expiry on the Claude Files API has fixed bounds. The shortest is 1 hour (3,600 seconds) and the longest is 90 days (7,776,000 seconds). The Claude Java SDK takes the value through `expiresInSeconds` as a whole number of seconds, such as `86400L` for a day:

```java
FileUploadParams params = FileUploadParams.builder()
    .file(Paths.get("/path/to/doc.pdf"))
    .expiresInSeconds(86400L)
    .build();
FileMetadata hints = client.files().upload(params);
```

The dropdown therefore runs from 1 hour to 90 days, with each choice converted to seconds. The clock starts at upload and the value can't be changed later. Setting it does not guarantee deletion. Using `client.files()` without a beta header needs SDK 2.56.0 or later.